League's leadership committed to Claude without running a formal head-to-head evaluation of AI tools. According to Anthropic's case study on the healthcare company, a new generation of Claude models arrived in December, and League teams already experimenting saw a step change in what agents could carry. Jordan Christensen, League's SVP of Data and AI Engineering, explained the decision: "The pace of change is so fast that your bake-off is going to be wrong as soon as you finish the bake-off. We'd rather pick the direction we believe in and go deep."